**Q: I just finished my very first call with a potential customer and have two pages of messy notes. I'm new to all this. What do I do with them now?**

Debrief with Claude. The Idea stage chapter of Anthropic's guide "The Founder's Playbook: Building an AI-Native Startup" advises founders to do this after each customer interview. Feed Claude your notes and ask it to identify three things: what confirmed your hypothesis, what challenged it, and what was genuinely surprising. The hypothesis here is your testable statement of who has the problem, how often, how severely, and what they currently do about it. This per-conversation debrief is separate from the later analysis of a whole batch of interviews, which the guide assigns to Claude Cowork.